For a greenhouse controller's daily summary, an embedded developer assembles each HTTP request as a plain string. She wants to try an experimental Claude API capability and needs the full header block, with nothing left for a library to supply.

A raw Messages request that enables a beta feature carries four headers:

```http
POST /v1/messages
Authorization: Bearer YOUR_API_KEY
anthropic-version: 2026-10-21
anthropic-beta: BETA_FEATURE_NAME
content-type: application/json
```

`Authorization` holds her API key after the word `Bearer`. The version header is `anthropic-version: 2026-10-21`, and the content type is JSON. The opt-in line is `anthropic-beta`, where the placeholder `BETA_FEATURE_NAME` is replaced by the exact name that the feature's documentation states. An invalid name, or a beta that her organization can't access, returns a `400` error. Betas are experimental, so the feature may change with notice or be removed.